One Cyrillic letter is enough to turn `amazon.com` into `аmazon.com`, a separate domain that no reader could tell apart by appearance. Lookalike Unicode characters of this kind can slip past `allowed_domains` and `blocked_domains`, the lists that control which domains the Claude API's web tools reach. Two habits guard against it: using only ASCII domain names in allow and block lists, and auditing current entries for non-ASCII characters. The technique being defended against is called a homograph attack.